# Design note: a scripted Claude Code job

**Goal.** Run Claude Code from a script with `claude -p`, with minimal startup work and defined behavior on failure. This note uses options that shipped in versions 2.1.81 (March 20, 2026) and 2.1.83 (March 25, 2026).

**Startup.** Version 2.1.81 added `--bare` for scripted `-p` calls. The flag skipped hooks, LSP, plugin sync and skill directory walks, and it fully disabled auto-memory. It also disabled OAuth and keychain authentication, so the job had to supply `ANTHROPIC_API_KEY` or an `apiKeyHelper` passed via `--settings`.

**Credentials in child processes.** If the key sits in an environment variable, the job can keep it away from the commands that Claude runs. Version 2.1.83 added `CLAUDE_CODE_SUBPROCESS_ENV_SCRUB=1`, which stripped Anthropic and cloud provider credentials from the environments of the Bash tool, hooks and MCP stdio servers.

```bash
export ANTHROPIC_API_KEY="your-key"
CLAUDE_CODE_SUBPROCESS_ENV_SCRUB=1 claude --bare -p "Summarize the failing tests"
```

**Sandbox failure.** A job with the sandbox enabled can stop when the sandbox is missing. The `sandbox.failIfUnavailable` setting from 2.1.83 made Claude Code exit with an error when the enabled sandbox could not start, where it would otherwise have run unsandboxed.

**Streaming failure.** When streaming fails, Claude Code can fall back to a non-streaming request. In 2.1.83 that fallback's token cap rose from 21k to 64k and its timeout rose from 120s to 300s (local), which made truncation less likely. The same release added `CLAUDE_CODE_DISABLE_NONSTREAMING_FALLBACK` for turning the fallback off. The command above leaves that variable unset and keeps the fallback.